A tester who is planning quarterly or annual SOX 404 testing, who needs a sample for a revenue, procure-to-pay (P2P), IT general controls (ITGC) or close control, who wants a template for a testing workpaper, or who has found a control deficiency to evaluate and classify is facing one of the tasks that a single skill in Anthropic's Finance & Accounting plugin is meant for. That skill is sox-testing, in the anthropics/knowledge-work-plugins repository on GitHub.